**Keeping every session to the smaller window**

Viktor leads a mobile team and wants all Claude Code sessions held to 200K tokens of context. He has been asking people not to pick the large-window entries in the model picker, but that doesn't cover Sonnet 5.6, which uses 1 million tokens by default.

One environment variable handles both cases. It can go in the shell or in a Claude Code settings file:

```bash
export CLAUDE_CODE_DISABLE_1M_CONTEXT=1
```

Once it is set, Claude Code removes the `[1m]` model variants, which give Opus 4.6 and Sonnet 4.6 their 1M window, from the model picker. It also treats models that normally default to 1M (Fable models, Sonnet 5 and later, Haiku 5.5, and Opus 4.7 and later) as having a 200K context window. Sessions then compact at 200K, or stop there if auto-compaction is off.